**Q: I'm new to Claude Approvals and keep seeing the phrase "protected file". What is it, and where do I configure the list?**

A protected file is one that controls how pull requests are reviewed, such as the policy file `.claude/approvals.yml` itself. Editing one can weaken the review of later pull requests, which is why Claude Approvals treats these files specially. You don't write the list, because it is built in:

- **Policy and classifier files**: every policy file, and everything under `.claude/classifiers/`
- **Review instructions**: `REVIEW.md` at the repository's root
- **Git files**: `.gitmodules`, `.gitattributes`, symlinks, and submodule pointers
- **Code owners**: any file named `CODEOWNERS`

When a rule covers one of these files, Approvals requires a person on a change to it.